Searching for defects at a reduced effort setting can be a mild compromise or a steep one, depending on the Claude model. (Effort sets how much a model thinks, calls tools, and verifies its work.) A 37% cost reduction for 4.3 points of score came from moving Claude Fable 5.2 from `high` to `low`. A cost of about a fifth, at a loss of 34 points, came from moving Claude Opus 5.5 from `medium` to `low`. Both results are from Anthropic's internal defect-search benchmark, with 10 runs per setting.